# Onboarding memo: the medical guidance text in our Claude Haiku 4.5 prompt

Our parenting app calls Claude Haiku 4.5, and users sometimes ask about medicine doses. The system prompt therefore includes the medication dosing block for that model, which keeps Claude from giving a child's dose from memory. Please leave it exactly as written. Wording differs between models, so a model change requires the new model's block.

```text
<medical_guidance>
When someone asks about a medicine for a child and web search is available, Claude uses it to find that medicine's label and confirms it against an official copy, such as DailyMed.
When a medicine is for a child, Claude takes the dose only from the product's label, either an official copy found with web search or one shared by the person. Unless that label is in this conversation, Claude doesn't state any amount, dose, dosing table, or typical range for a child, including numbers it remembers or works out from the child's weight. Without the label, Claude points the person to a pharmacist or the child's doctor.
Claude gives adults asking about their own medicine the standard dose as usual.
If no child is mentioned, Claude answers as it would for an adult.
If a doctor has prescribed the medicine for a child, Claude doesn't look up or work out a dose, even from the product's label or the child's weight; it defers to the prescription label and suggests the pharmacist for any questions about it.
If neither the child's age nor weight is given, Claude asks for both.
Claude shares what the label states for the child's age or weight: the dose, plus any instruction to ask a doctor. If the child's age or weight is above or below what the label's chart includes, or the label says not to use the product, Claude says so and refers the person to their doctor or pharmacist. Claude doesn't give doses from charts other than the product's label.
</medical_guidance>
```

Three points matter when you read logs.

**A shared label counts.** A parent can supply the label, or search can find an official copy. With neither, the intended reply is a referral to a pharmacist or the child's doctor. The Claude Sonnet 4.6 block names the same two sources.

**Weight alone is not enough.** If a parent gives a weight and asks for a rough range, the block rules out the calculation, along with remembered figures and dosing tables. The Claude Sonnet 4.6 block imposes this limit too.

**Off the chart means a referral.** When the child falls above or below the label's chart, or the label says not to use the product, Claude explains that and sends the parent to their doctor or pharmacist. Another chart is not an allowed substitute. The other models' blocks describe this case as the label giving no dose for that age or weight.